**New to this. What's the curl command to check a file's details on the Claude API with my API key?**

Set two environment variables first: `FILE_ID` with the ID of the file and `ANTHROPIC_API_KEY` with your key. Then call the Get File Metadata endpoint, `GET /v1/files/{file_id}`, on `api.anthropic.com`:

```bash
curl https://api.anthropic.com/v1/files/$FILE_ID \
    -H 'anthropic-version: 2026-10-21' \
    -H "Authorization: Bearer $ANTHROPIC_API_KEY"
```

The file ID goes at the end of the URL. The first header sets `anthropic-version` to `2026-10-21`, and the second sends your API key as a bearer token in the `Authorization` header. On success you get a 200 response whose JSON is a `FileMetadata` object, with details such as `filename`, `mime_type` and `size_bytes`.